A mobile developer checks her branch for vulnerabilities before each merge and is tired of stepping through a menu when she already knows what she wants.

The Claude Security plugin for Claude Code lets her skip it. She can type the job after the command:

```
/claude-security scan my branch at high
```

Here `high` is the effort level, meaning how much work the scan does. Plain words work too, such as "run a Claude Security scan on the whole repo at medium".

A scan asks her once to confirm its time and token cost, unless her request already accepts that cost. As it runs, it reports each stage when the stage starts, and she can see the detail by running `/workflows`. The report is assembled when the agents are done.